A recruiting tool extracts candidate details from résumés into JSON with Claude Sonnet 5.6 and structured outputs. The schema requires a graduation year as an integer. Some résumés have none, and although the prompt says "use null if missing", invented years appear now and then.

The schema is what needs changing. With structured outputs or strict tool use, when a schema requires a value that the input text lacks, Claude Sonnet 5.6 can make one up or fail to match the schema. Requesting `null` in the prompt isn't enough. The field itself has to allow it, for example through a `{"type": "null"}` branch in `anyOf`:

```json
{ "anyOf": [{ "type": "integer" }, { "type": "null" }] }
```

The developer should review each required field and allow `null` wherever a résumé might be silent.